**`docs:read:admin` and `docs:write:admin`**

`docs:read:admin` is a classic Zoom OAuth scope in the Docs category, described as "Get basic info of the file". Two APIs are associated with it: "List all children of a file" and "Get metadata of a file". Its counterpart `docs:write:admin` carries the description "Edit basic info of a file" and also has two APIs, "Create a new file" and "Modify metadata of a file". These pairings come from the classic scopes reference of the Zoom plugin in the `anthropics/knowledge-work-plugins` repository.